Twelve tidy steps, no dates. That is what a gym chain's operations tool produced when a manager asked Claude Opus 5.6 to plan the rollout of new check-in kiosks across its branches. Nothing covered a trial period at the first location or a pause before the next ones.

Plans from Claude Opus 5.6 might leave out timelines and waiting periods, such as those for a rollout. The API gives the model a short system prompt note about its approximate writing speed, and its time estimates for a given task usually assume that the model does the work.

The developer can fix this in the request by asking for a timeline and stating who will do the work:

```text
Plan the kiosk rollout and include a timeline with waiting periods
between branches. Two field technicians will do the installation.
```